**Q: My Claude Managed Agents agent is defined in Terraform and will be pulling web pages. What can I adjust on the tool that fetches URLs?**

The Anthropic Terraform provider exposes six optional attributes under `tools.agent_toolset_20260401.configs.web_fetch` in the `anthropic_beta_agent` resource:

- `allowed_domains` limits fetching to the listed domains and their subdomains.
- `blocked_domains` names domains, with their subdomains, that are never fetched. It cannot be combined with `allowed_domains`.
- `enabled` sets whether the tool is available to Claude, overriding `default_config`.
- `max_content_tokens` caps the tokens of fetched text included in context per call, and it does not apply to binary content such as PDFs.
- `permission_policy` controls whether calls are auto-approved or require confirmation.
- `url_sources` selects which sources contribute URLs the tool may fetch, and omitting it allows every source.